A wealth advisor wants to read what management said to analysts on yesterday's call, but the company's website shows only an audio link. The earnings-analysis skill, which ships in the earnings-reviewer plugin of Anthropic's financial-services repository, lists where an earnings call transcript can be found.

The company's investor relations site comes first, since some companies post transcripts directly. Seeking Alpha is the next source, searched with "[Company] [latest quarter] earnings call transcript". AlphaStreet and Motley Fool are named as alternatives. When no transcript is available yet, the skill tells Claude either to listen to the webcast replay or to note that the transcript has to be waited for. Whatever the source, the transcript's date must be checked against the release date before use.